**`invalid_scope` and the `billing:attribution` scope**

`invalid_scope` in Claude Platform OAuth (beta) often involves `billing:attribution`, the scope that lets your app bill a customer's Claude organization for Claude API requests. It is returned when a refresh of such a billing connection includes a `scope` parameter, and when `billing:attribution` was removed from your app. After that removal, a code exchange also uses up the authorization code. More generally, requesting any scope the app isn't allowed produces the same error.